Users of Sofia's writing assistant complain that it feels slow to start typing. She wrapped a stopwatch around her streaming loop, but she has no history to chart.

The Anthropic Python SDK's OpenTelemetry tracing (beta; names can change between versions) records this on every streamed Messages API request. The span, a timed record of the call, has the usual name `anthropic.messages.create` plus two extra attributes. One is `gen_ai.request.stream=true`. The other, `gen_ai.response.time_to_first_chunk`, is the number of seconds from sending the request to the first `content_block_delta` event, and it serves as her time-to-first-token metric.

```python
with client.messages.stream(
    model="claude-sonnet-5-5",
    max_tokens=2000,
    messages=[{"role": "user", "content": "Write a haiku about distributed tracing."}],
) as stream:
    for text in stream.text_stream:
        print(text, end="", flush=True)
```

When extended thinking streams, that first delta is a thinking delta rather than visible text, so the metric then marks the start of thinking.